**Allowing user namespaces for bubblewrap on Ubuntu**

When Ubuntu's AppArmor keeps bubblewrap from working, Claude Code's Bash sandboxing needs `/usr/bin/bwrap` to be allowed user namespaces. Granting that also lets programs besides Claude Code bypass Ubuntu's restriction through bubblewrap while the grant exists. These commands create the profile and load it:

```bash
sudo tee /etc/apparmor.d/bwrap > /dev/null <<'EOF'
abi <abi/4.0>,
include <tunables/global>

profile bwrap /usr/bin/bwrap flags=(unconfined) {
  userns,
  include if exists <local/bwrap>
}
EOF
sudo systemctl reload apparmor
```

Restart Claude Code afterward. The resulting file is the AppArmor profile `/etc/apparmor.d/bwrap`.